**When a skill's content appears twice in a conversation**

A second full copy of a skill's instructions shows up in a Claude Code conversation only when the text has changed since the earlier invocation. New arguments can cause that, and so can fresh output from one of the skill's dynamic context commands. When nothing has changed, the conversation gets a brief note saying the skill is already loaded. Claude Code chooses between the two when Claude re-invokes the skill, by whether the rendered `SKILL.md` content matches the copy in context.